# Code review: a Claude Code plugin evaluation command and marketplace setup

This change adds a `claude plugin eval` step and registers a plugin marketplace, the place Claude Code installs plugins from. Three comments follow.

**Comment 1: argument order and tool name**

The submitted command puts the flag ahead of the target:

```
claude plugin eval --disallow-tools <tool-name> <target>
```

Your run reported `cannot be disallowed`. The fix for that message has two parts: give the exact name of a built-in tool, and put the target before `--disallow-tools`. Please reorder it:

```
claude plugin eval <target> --disallow-tools <exact-built-in-tool-name>
```

**Comment 2: marketplace name**

The log shows a message of the form `"<name>" is another spelling of "<reserved>", a reserved marketplace name`. Claude Code reserves some marketplace names and treats variant spellings of them the same way, so please choose an unrelated name. Avoid anything that poses as official, which fails with `Marketplace name impersonates an official Anthropic/Claude marketplace`. Using the reserved name itself gives `Cannot add marketplace "<name>": Claude Code reserves this name and cannot register a marketplace under it`.

**Comment 3: a marketplace that managed settings also declare**

Your description says that a second marketplace is declared in managed settings but currently stands from another source. Be aware of two states in which it can't be taken back. One lasts as long as the declared source is unreachable. The other arises when the installed-plugins list is unreadable, and it is reported like this:

```
The list of installed plugins (installed_plugins.json) could not be read, so marketplace "<name>", which managed settings declare, cannot be taken back from another source
```